Last week's release of a board-meeting minutes summarizer reorganized its long instructions. The Ruby developer fears that the edit quietly stopped the Claude API from reusing them, and wants a log line that settles it on every request.

The response already carries the evidence. When prompt caching is in use, meaning that a block is marked with `cache_control: { type: "ephemeral" }`, the Anthropic Ruby SDK exposes two fields under `message.usage` for verifying hits: `cache_creation_input_tokens` and `cache_read_input_tokens`.

```ruby
message = client.messages.create(
  model: :"claude-opus-5-6",
  max_tokens: 16000,
  system_: [
    { type: "text", text: instructions, cache_control: { type: "ephemeral" } }
  ],
  messages: [{ role: "user", content: transcript }]
)

puts "created: #{message.usage.cache_creation_input_tokens}"
puts "read: #{message.usage.cache_read_input_tokens}"
```

Logging both numbers for consecutive Claude Opus 5.6 requests shows whether the reorganized instructions are being read from the cache.